**Building a test fixture for mixed attachments**

*I want a realistic mock of List project attachments from the Compliance API (Claude Enterprise), one upload and one text doc. Should both objects have identical keys?*

No. In Anthropic's example response, the `project_file` entry (an upload) has two keys that the `project_doc` entry (plain text) lacks, `size_bytes` and `md5`:

```json
[
  {
    "id": "claude_file_01UaT9wBcDfGhJkLmNpQrSv7",
    "created_at": "2026-04-10T08:09:10Z",
    "filename": "dashboard_mockup_v1.pdf",
    "mime_type": "application/pdf",
    "size_bytes": 482133,
    "md5": "56367e4d2705cc9c025ad07424e944f0",
    "type": "project_file"
  },
  {
    "id": "claude_proj_doc_01YnT8sBcWvUtXzQpMkRfDgH",
    "created_at": "2026-04-10T08:09:11Z",
    "filename": "requirements.md",
    "mime_type": "text/plain",
    "type": "project_doc"
  }
]
```

The PDF reports `application/pdf`. The `requirements.md` document reports `text/plain` and has five keys in total: `id`, `created_at`, `filename`, `mime_type`, and `type`. Use this array as the `data` value of your mock page.